**Q: My portal for the commerce-agents Managed Agents merchant agent shows chat fine, but the session stalls after `present_suggestions`. What am I missing?**

Most likely a reply. Your portal renders `agent.message` events as chat, but an `agent.custom_tool_use` event is a presentation tool call that the portal executes. For each one, the portal does the following:

1. It validates the payload against `merchant_agent/tools/presentation.py`.
2. It fills in metric values, alert records and the change diff by id from your own systems, with `merchant_agent/enrichment.py` as the reference join.
3. It renders the result.
4. It replies with a `user.custom_tool_result`.

Every such call needs that reply, `present_suggestions` included, or the session waits.